In the Anthropic Python SDK, progress updates (short notes from Claude between tool calls) are requested through the beta namespace, `client.beta.messages.create`. Beyond the usual `model`, `max_tokens`, `tools` and `messages`, the call passes a `thinking` object with `"display": "updates"` and lists the beta in `betas`, since the display setting is in beta.

```python
client = anthropic.Anthropic()

response = client.beta.messages.create(
    model="claude-sonnet-5-5",
    max_tokens=16000,
    thinking={"type": "adaptive", "display": "updates"},
    betas=["thinking-display-updates-2026-08-18"],
    tools=[
        {
            "name": "read_file",
            "description": "Read a file in the repository.",
            "input_schema": {
                "type": "object",
                "properties": {"path": {"type": "string"}},
                "required": ["path"],
            },
        }
    ],
    messages=[
        {"role": "user", "content": "Find out why the nightly export stops early."}
    ],
)
```